Marketing wants to launch a product under a new name. If I run the name through Claude's IP Legal plugin, I get a list of potential problems and not a legal sign-off. Is that correct?

Yes. The `clearance` skill in the IP Legal plugin performs a first-pass trademark clearance. It combines two checks, a knockout check and a similar-marks check, and its output is a flag list. The listing states plainly that this is "not a clearance opinion." Your case fits its intended use: the skill is for when a new mark is proposed or when someone asks whether a mark is available.